**Do I wrap my driver in a tool definition?**

*I'm used to describing tools with a name and a schema. For a browser driver, do I convert it to that form before giving it to the tool runner?*

No conversion is needed. With the beta browser and computer toolsets in Anthropic's Python and TypeScript SDKs, the driver instance itself is the entry in `tools`. A driver is the object that operates your browser or desktop, and the tool runner is the SDK helper that can run the agentic loop. If your instance is named `browser`, the Python argument is:

```python
tools=[browser]
```

The TypeScript property is:

```typescript
tools: [browser]
```

Pass the instance that you created, not the driver class.